How to phrase a question for one particular system, which conversation it belongs in, and how to handle an answer that only that system gives are all details that shift whenever the system itself changes. Claude for Financial Advisors gathers them in one folder per provider, whose name matches the connector's key in `.mcp.json`. An example is `providers/cais/ask-caisey.md`, which follows the pattern `providers/<provider>/<job>.md`. The contributing guide calls these provider files.